`str_replace_based_edit_tool`, the text editor tool that gives Claude file viewing and editing, does not have to be the only tool in a Messages API request. It works alongside other Claude tools. A developer who combines them has two things to check. First, the tool version should match the Claude model being used. Second, the token estimate should cover the additional usage of every tool in the request, since the text editor tool's own added input tokens are only one part of the total.